**Q: Wingspan tools in Claude are giving me a permission error, and earlier they came back empty. Anything built in to work out why?**

Yes, the Wingspan plugin for Claude includes a component called `troubleshooting-connection`, which diagnoses Wingspan connection and permission problems. Both of your symptoms appear among the cases its description names: a Wingspan tool returning an authentication or permission error, and the tools reporting nothing at all. It is separate from the plugin's `connect` component, which checks the connection and reports who it is signed in as. For diagnosing the error and the empty results, `troubleshooting-connection` is the one to use.